Research in Claude is the choice for a more thorough deep dive than Web Search provides. With a family recipe, it suits the goal of learning the full context around the dish. Claude can draw on culinary databases, historical sources and the user's own saved recipes across connected tools, then synthesize everything into a report with citations. Research is enabled from the (+) menu in the chat bar.